The week of included Fable models is the Claude Fable 5.2 launch offer for Pro plans and standard seats on Team plans, which otherwise use Fable models with usage credits. From November 9, 2026 through November 16, 2026 at 11:59 pm PT, all Fable models (Fable 5.2, Fable 5.1, and Fable 5) draw from the plan's weekly usage limits. Up to 50% of those weekly limits can go to Fable models at no extra cost. Once that 50% is spent, or the week is over, Fable usage is billed to usage credits if they are turned on.